Before approving a new host feature, Farah, a security engineer, wants to understand what happens when a button inside an embedded interface triggers an action on a Model Context Protocol (MCP) server. She asks who defines the isolation rules, what the interface is allowed to do, and whether such actions can be traced afterwards.

For MCP Apps, the official extension for interactive user interfaces over MCP, those questions make up the security model, and the MCP Apps Working Group is responsible for it. That model spans the threat model, sandboxing, security policy, permissions and the auditability of UI-initiated actions. A second community group is related: the Security IG, connected on sandboxing, permissions and review of UI-initiated actions. Farah should take extension-level security concerns to the MCP Apps Working Group, knowing the Security IG is linked on those topics.